**I'm writing one Python helper that starts Claude Managed Agents sessions, some with data files and some with MCP servers. Which arguments are shared and which vary?**

Three arguments to `client.beta.sessions.create` suit both cases: `agent`, `environment_id` and `async_tools`. The `agent` value may be the plain `agent.id` or a dict that includes the version.

```python
common = dict(
    agent={"type": "agent", "id": agent.id, "version": agent.version},  # or agent.id
    environment_id=environment.id,
    async_tools={"type": "enabled"},
)

with_file = client.beta.sessions.create(
    **common,
    resources=[{"type": "file", "file_id": file.id, "mount_path": "/data.csv"}],
)
with_mcp = client.beta.sessions.create(**common, vault_ids=[vault.id])
```

What changes is the last piece: `resources` mounts uploaded files, and `vault_ids` attaches vaults, which hold credentials for the agent's MCP servers. Create the agent beforehand, outside the request path.